**Practice problems: roles and scopes for Developer API keys on Claude Platform**

Background: Developer API keys are secrets, created in the Claude Console, that authenticate calls to Claude. A personal key belongs to a person, and a legacy workspace key belongs to no identity.

**Problem 1.** Ravi is an organization developer. His script calls Claude in the Staging and Analytics workspaces, and his role allows API use in both. Can he create one personal key for the two?

*Solution.* Yes. Personal and service account keys are scoped either to one workspace or to the organization, and organization developers and admins may create organization-scoped personal keys. Since such a key works in several workspaces, each Claude API request must name one:

```http
POST /v1/messages
Authorization: Bearer YOUR_API_KEY
anthropic-workspace-id: YOUR_WORKSPACE_ID
anthropic-version: 2026-10-21
content-type: application/json
```

**Problem 2.** Ravi cannot find himself listed as a member of the default workspace. Is he blocked from creating keys there?

*Solution.* No. The default workspace has no member list, which is why organization developers and admins can create both personal keys and workspace keys in it.

**Problem 3.** Noor is a Workspace Limited Developer in Support. Which keys does that role let her create?

*Solution.* In Support she can create a personal key scoped to that workspace or a legacy workspace key. Workspace Developer and Workspace Admin grant the same two options.

**Problem 4.** Lin is an organization admin who was never given a role in Support. Can Lin create a personal key scoped to it?

*Solution.* Yes, because organization admins have the Workspace Admin role in every workspace.

**Problem 5.** Ravi becomes a member of Support. What does that add?

*Solution.* As an organization developer who is a member, he can now create personal keys scoped to Support.